Falcon Guard is the name shared by a group of tools in the Local Falcon plugin for Claude. The plugin's Claude marketplace listing shows four tools for adding locations and controlling protection, and two for Guard reports:

```
addLocationsToFalconGuard
pauseFalconGuardProtection
resumeFalconGuardProtection
removeFalconGuardProtection
listLocalFalconGuardReports
getLocalFalconGuardReport
```

The two report tools carry `LocalFalcon` in their names, while the other four use `FalconGuard` without "Local".